Cache writes are more expensive than cache reads on Claude Platform, and this difference surfaces when a refused request changes models. Whatever the refusing model had cached stays with that model, because every Claude model maintains a prompt cache of its own. The second model normally has to store the conversation afresh, so the developer pays to cache the same content again. The Messages API beta designed to cancel that repeated expense is called fallback credit, and it's enabled with `fallback-credit-2026-07-01`.